**Networking asked which MCP tunnel setup errors could be their forward proxy's fault. What do I tell them?**

Give them three errors from the setup component of a Claude Enterprise MCP tunnel.

- **401:** Check first whether the forward proxy removes the `anthropic-beta` header, and make it pass the header if so. Otherwise, run setup with a new token.
- **404 with a message other than `Tunnel not found`:** Check that any forward proxy passes `anthropic-beta`, and use images that passed release verification.
- **`certificate signed by unknown authority`:** Follow the forward proxy instructions from "Choose what the forward proxy inspects". At **Continue the deployment**, use the case for a failed setup.

The standing requirement for their side is that `anthropic-beta` passes through the proxy.